A background job resends the same Claude API request ten times, pausing longer before each attempt, and gets HTTP 429 every time with no `retry-after` header. One cause that fits this pattern is the tier's monthly spend cap, the maximum an organization can spend on the API in a calendar month. With that cap reached, no retry succeeds, whether the application issues it or the SDK does so automatically, until access comes back.